**Q: How does lead-triage decide that its scores aren't telling leads apart, and what does Claude tell the owner?**

The lead-triage skill in Anthropic's Small Business plugin tells Claude to check before showing a ranked list of HubSpot leads. If the top and bottom composite scores differ by less than 10 points, the scoring model has not separated anything, and Claude is to say so plainly. The skill supplies this wording: "These leads score almost identically — your CRM has no logged emails, calls, or site visits for them, so the engagement and fit signals are all empty. Here they are ordered by what the CRM does know." The leads are then ordered by CRM fields, not by composite.